`betas` is the single optional argument of the `anthropic_beta_vault` data source in the Anthropic Terraform provider, a public beta. It takes a List of String, and each value is sent in the `anthropic-beta` header. These values are additions: `managed-agents-2026-04-01` is always sent, and the provider's own `betas` go in the header too.

```hcl
data "anthropic_beta_vault" "example" {
  vault_id = "<vault identifier>"
  betas    = ["<additional beta value>"]
}
```